**Decision guide: retry, wait or stop after a failed Artifact download**

A client of the Compliance API's Download Code Artifact Content endpoint (`GET /v1/compliance/apps/code/artifacts/{artifact_id}/content`) can sort failures by what has to happen next.

**Retry after a delay.** A `503` means the content can't be produced right now. If `Retry-After` is present, wait that many seconds; otherwise back off and retry. A `422` with `cmek_org_unsupported` affects organizations that use customer-managed encryption keys and means the export can't currently be served. Try later, and contact Anthropic support if it keeps happening.

**Fix something first.** A `400` whose `error.details.error_code` is `cmek_key_disabled` means the organization's customer-managed encryption key can't be used, perhaps because it is disabled or revoked. The retry belongs after the key can be used again. A `404` has two possible causes: the Artifact doesn't exist, or this API key cannot read it.

**Stop.** A `422` with `file_set_unavailable` (a path in the latest version cannot be exported) or `document_too_large` (a Claude Doc or Claude Sheet export over 16 MiB) should not be retried.

**Discard despite a `200`.** The body is streamed, so the status goes out before the content is finished. An error that arises mid-download, such as a file stored compressed that proves too large once decompressed, ends the body early. Running past a time limit does the same, which can cut off a large ZIP on a slow connection. For a single file with no `Content-MD5` header, the one symptom is a transfer that aborts before its last chunk. Record such a download as failed rather than keeping the partial bytes as a result.